`"discover": false` belongs in the `mcp_servers` entry of any remote MCP server that needs no authentication, when the Claude Office add-ins (Excel, PowerPoint, Word, Outlook) run on a third-party platform. An entry like that has no `headers`, and `discover` defaults to `true` without them. Leaving the field out makes the add-in offer a sign-in that the server can't complete.

```json
{ "url": "https://docs.example.com/mcp", "label": "Public docs", "discover": false }
```